An `organization` grant is an RBAC Role Permission in the Claude API whose `resource` has type `"organization"`. Its `action` takes one of three forms. It can be a product-feature entitlement, for example `chat`. It can be an admin-panel permission entitlement, named with the pattern `permission_*`. Or it can be a blanket capability-access mode, either `capability_access_all` or `capability_access_all_ga`. Such grants are read through the beta List RBAC Role Permissions endpoint of the RBAC Roles API, available to Claude Enterprise organizations only.